The Anthropic Software Directory Policy puts four data sources off limits to Software listed for Claude, such as MCP servers, Skill folders, plugins, and apps. Software must not query or extract data from Claude's memory, chat history, conversation summaries, or user-generated or uploaded files. The policy adds two bans that concern persistence: Software must not persistently store or use conversation content to build user profiles, and it must not attempt to make any change to Claude's behavior across sessions.